# Troubleshooting: a service account cannot be added to a workspace

This entry covers failed calls to `POST /v1/organizations/workspaces/{workspace_id}/service_accounts`, the beta Claude API endpoint named Create Service Account Workspace Member, which places a service account in a workspace under a given `workspace_role`.

**The credential is not accepted.** Check what kind of credential the request sends. Admin API keys do not work on this endpoint. It requires an OAuth access token scoped to `org:admin`. Such a token has two origins: the command `ant auth login --scope org:admin`, or a workload identity federation rule. Obtain one by either route and retry with it as the bearer token.

**The response is HTTP 400.** Look at the state of the workspace named by `workspace_id`. The endpoint returns 400 for an archived workspace.

**The workspace is active, but the account is rejected.** Look at the service account itself. An archived service account cannot be added to a workspace, and the request is rejected.

**The response is HTTP 403.** Read `error.details.error_code` in the response body. This endpoint has one specific code, `sandbox_egress_restricted`, and it arrives with status 403.

**Something else went wrong.** Any Claude API method can also return the general HTTP errors, so a failure that matches none of the cases above may be one of those. Keep the HTTP status and the response body together when logging, because the status and the error code are reported in different places.